**Q: Running the Claude apps gateway on Amazon Bedrock. Why would it need `bedrock:CountTokens`?**

It uses that permission to count input tokens for aborted requests. Claude Code 2.1.260 (September 3, 2026) changed the Claude apps gateway on Amazon Bedrock so that, when a request is aborted, its input tokens are counted with AWS's free CountTokens API. Before that release, the gateway got the count by sending a one-token request.

For the newer method to work, grant this permission:

```
bedrock:CountTokens
```

The change was described for the gateway on Amazon Bedrock and for aborted requests, so that is the setup and the case where the grant matters.